`agent.message` is the event type that carries an agent's reply on the event stream of a self-hosted Claude Managed Agents session. The event has a `content` list of blocks, and the words are in the `text` field of blocks whose type is `"text"`. This Python fragment prints them from an open `stream`; it shows only the printing, not the checks that end the loop:

```python
for event in stream:
    match event.type:
        case "agent.message":
            for block in event.content:
                if block.type == "text":
                    print(block.text, end="")
```